Console enablement of HIPAA readiness on Claude Platform on AWS has three prerequisites. The organization holds an active private offer for Claude Platform on AWS, it has no Zero Data Retention (ZDR) arrangement, and the person signing in to the Claude Console has the Admin role. After the offer is accepted, the **HIPAA compliance** card may need a day or more to show up. Unmet requirements, or a card that still doesn't appear, go to the Anthropic account representative or the Anthropic sales team. Once enabled, the configuration is permanent.